A TypeScript team runs a recipe-scaling web app in which Claude adds up ingredient quantities through a tool. Replies land on the page in one lump, and the designer has asked for text that fills in gradually.

The app uses the tool runner, a beta helper in the Claude TypeScript SDK that executes tools when Claude requests them and manages conversation state. Adding `stream: true` to the parameters of `client.beta.messages.toolRunner` makes it deliver each turn incrementally.

```typescript
const client = new Anthropic();

const runner = client.beta.messages.toolRunner({
  model: "claude-opus-5-6",
  max_tokens: 1024,
  messages: [{ role: "user", content: "What is 15 + 27?" }],
  tools: [calculateSumTool],
  stream: true
});
```

In this code, `calculateSumTool` is the team's own tool definition. With the option set, the runner yields `BetaMessageStream` objects, one per turn, and the server iterates each one for events to forward to the browser.